# Troubleshooting: Checking a Claude Tag Salesforce Connection

**Situation:** You added the Salesforce connector to Claude Tag and aren't sure that it works or that its values are right.

**Run the test request.** In a channel where the connector is on, start a new thread and send:

```text
@Claude list the five most recently modified Opportunities in Salesforce.
```

Next, open Salesforce Setup and look at the login history of the integration user, the dedicated user that the Salesforce app runs as. The call should have landed under that user.

**Check the allowed host.** The **Allowed websites** field in the connect form shows an example host that can't resolve. It has to be given the org's own host, such as `yourcompany.my.salesforce.com`, before **Connect** is clicked.

**Correct the host on a saved connector.**

1. Go to **Organization settings > Claude Tag > Claude's connectors** and click **Salesforce**.
2. In the **Access from** table, open the menu on the credential's row and click **Edit**.
3. Change the host and click **Save**.

If you can't find **Allowed websites** in the **Edit connection** dialog, look for **Allowed hosts**. It is the same setting under a different label.

**Compare the credential fields.** Salesforce and the connect form use different names for the same values:

| Connect form field | Salesforce value |
| :- | :- |
| Client ID | The app's Consumer Key |
| Client secret | The app's Consumer Secret |
| Token URL | The org's token endpoint, such as `https://yourcompany.my.salesforce.com/services/oauth2/token` |

After any correction, repeat the test request in a new thread.